Three skills ship together in the Claude plugin that connects to learn.microsoft.com. Looking up documentation falls to microsoft-docs. Checking SDK code against official references is the work of microsoft-code-reference. Building a custom knowledge package for a particular Microsoft technology belongs to microsoft-skill-creator. All three are included in the plugin listed in the Claude marketplace as Microsoft Docs.